**`rating` of an automatic control whose check fails**

`rating` is a control's result in Claude Compliance API Security posture data. When the automatic check fails, `rating` is `failed` in every case except an accepted risk in effect. With no attestation, `status` is `failed` or `review`. A Failed attestation in effect leaves whichever `status` the check gives. A Completed attestation in effect produces `failed`, even if the check alone would give `review`. The Completed case has two further effects: the response returns `attestation` as `null`, and the Security posture page displays Passed although the API rates the control `failed`.